Your own record of started calls prevents repeated work after a reconnect in Claude Managed Agents with async tools (beta, header `managed-agents-2026-04-01`). Compare the calls that remain pending with that record, and don't start a recorded call again. Send its result once you have it. If the work was lost, send an error result stating that the outcome is unknown.